# Troubleshooting MCP Setup and Sessions in Claude Managed Agents (TypeScript, Beta)

**The agent seems to lack an MCP server's tools.** Compare two places in the `client.beta.agents.create` call. The server is declared under `mcp_servers`, and its tools come in through an entry in `tools`. The two names must be identical:

```typescript
mcp_servers: [
  { type: "url", name: "my-tools", url: "https://my-mcp-server.example.com/sse" },
],
tools: [
  { type: "mcp_toolset", mcp_server_name: "my-tools" },
],
```

Removing the built-in `agent_toolset_20260401` is unnecessary, because it can coexist with an `mcp_toolset`.

**You can't find where the MCP credential belongs.** It has no place in the server declaration on the agent. A vault stores credentials for MCP server URLs, and `client.beta.sessions.create` receives it as `vault_ids: [vault.id]`. Confirm that the session was created with that field.

**The agent doesn't search or fetch from the web.** Look for this built-in toolset configuration:

```typescript
{
  type: "agent_toolset_20260401",
  default_config: { enabled: true, permission_policy: { type: "auto" } },
  configs: [
    { name: "web_fetch", enabled: false },
    { name: "web_search", enabled: false },
  ],
}
```

Tools are enabled by default here with the `auto` permission policy, but both web tools are disabled individually. Set `enabled` to true for them only if the job needs the web.

**The state of a test session is unclear.** Fetch it by ID and read its `status` and `usage`:

```typescript
const session = await client.beta.sessions.retrieve("sesn_011CZxAbc123Def456");
console.log(session.status, session.usage);
```

**Old test sessions have piled up.** Find them with `client.beta.sessions.list()`. Pass an ID to `client.beta.sessions.archive` to archive that session, or to `client.beta.sessions.delete` to delete it.